**Q: What exactly does a cache-friendly screenshot pruning scheme look like for a Claude computer use agent?**

Anthropic describes a pattern it has tested in "Best practices for computer and browser use with Claude" (May 13, 2026). It uses two values: `keep_n`, the number of recent screenshots to retain, and `interval`, the size of each pruning batch.

1. The most recent `keep_n` screenshots stay at full resolution.
2. When the total screenshot count goes above `keep_n + interval`, the oldest `interval` screenshots are replaced with placeholders in a single pass.
3. Between those pruning events the message array is byte-identical from turn to turn, so the prompt cache breakpoints keep hitting.